Three plating vendors have replied to a buyer's request, and one ignored the requested format. He needs to see what that reply left out, compare the offers, and get the winning price into the customer quote.

In Claude for Manufacturing (anthropics/claude-plugins-official), the handoff contract `supplier-bid.md` defines this data. Dated 2026-10-13 for the supplier RFP loop, it was the eighth contract. The `supplier-quote-request` skill emits each bid at ingest and emits the selection record when the buyer decides. The same skill consumes the bids for comparison, and `quote-build` takes the awarded bid as an outside-processing line. The contract is the shape that the mandated response format in `skills/supplier-quote-request/reference/bid-comparability.md` asks for, so an off-format bid shows exactly which fields it did not supply.